**Setting types in the Compliance API effective settings response**

`GET /v1/compliance/organizations/{organization_id}/settings` in the Claude Compliance API returns a `settings` array, and every entry in it is a typed object. A Boolean setting has a `name` and a boolean `value`. An Integer setting has `type: "integer"` and a `value` that is a number or null, where null means no limit or value is in force. A String setting has `type: "string"`, and a null `value` means nothing is configured. Other types, such as `string_list`, also appear.

```json
{"type": "integer", "name": "account_session_duration_seconds", "value": null}
```